Binder Gauntlet's screen scores a candidate binder with three programs: fast ESMFold2, full ESMFold2 and Protenix. Each program runs five seeds and the best seed is kept. Interface confidence is measured as ipSAE (Dunbrack, 2025), taking the lower of the two chain directions, and the score labelled "all three" is the mean across the three programs. In the PD-L1 back-test, the binder side was always folded from its sequence alone and no similarity filter was applied.